In the `financial-statements` skill, part of the finance plugin in Anthropic's knowledge-work-plugins repository, the balance sheet reference format shows stockholders' equity as five lines and a total. The format then closes with total liabilities and stockholders' equity. Retained earnings carries the alternative label accumulated deficit, and accumulated other comprehensive income may be a loss:

```
Stockholders' Equity
  Common stock
  Additional paid-in capital
  Retained earnings (accumulated deficit)
  Accumulated other comprehensive income (loss)
  Treasury stock
Total Stockholders' Equity

TOTAL LIABILITIES AND STOCKHOLDERS' EQUITY
```